Four minutes is how long a self-hosted Claude Managed Agents server lets one MCP tool call run by default before giving up on it. A deployment whose MCP tools take longer than that to finish needs a larger value. The duration applies to each call individually and is set through `limits.mcp_call_timeout`, which defaults to `4m` and has the environment variable `CMA_LIMITS__MCP_CALL_TIMEOUT`.